To restrict a Claude Desktop device that has a bootstrap server to third-party inference, an administrator puts `deploymentMode` with the value `3p` in the MDM profile, because the bootstrap response overrides the profile's older restriction key. Where no bootstrap server is involved, that older key set to `true` in a managed source matches `3p`, except when `deploymentMode` is `1p`. The older key is `disableDeploymentModeChooser`: versions earlier than 4.16336.0 use it, and newer ones continue to read it.